ip-innovation-harvesting, a skill in the Patsnap IP Plugin from Patsnap, is for turning real R&D (research and development) problems, proposals or invention disclosures into patentable ideas. It keeps the facts that were supplied, compares them with prior art, and lists the differences along with the experiments still needed. The plugin appears in the Claude plugin marketplace.